A university research coordinator named Hollis has exported his Zoom tokens and restarted Claude Code. Before telling his lab that the setup works, he wants a checklist of what should now be visible.

The OAuth setup guide in the partner-built Zoom plugin for Claude verifies each connector by the tools that the client can see. For the main Zoom MCP connector, Hollis confirms four tools:

- `recordings_list`
- `search_meetings`
- `get_meeting_assets`
- `get_recording_resource`

The dedicated Zoom Docs server is checked separately, and there the client should see two tools:

- `create_file_with_content`
- `get_file_content`

The two connectors read different environment variables: `ZOOM_MCP_ACCESS_TOKEN` for the main one and `ZOOM_DOCS_MCP_ACCESS_TOKEN` for Docs. Hollis checks each list against its own connector.